**When `ANTHROPIC_*_BASE_URL` has no effect on the Claude apps gateway**

Setting an `ANTHROPIC_*_BASE_URL` variable in the Claude apps gateway's environment does not redirect its Bedrock, Vertex or Foundry upstreams. They stopped honoring those variables on November 9, 2026, with Claude Code 2.1.321. An operator who relied on them to reach a different endpoint needs to move that address onto the upstream itself, in `base_url`.